**Q: I'm fairly new to this. Our Claude Desktop on third-party guide tells me to put a setting on a Linux SSH host and inside a WSL distro. What file am I supposed to edit?**

Both use the same path: `/etc/claude-code/managed-settings.json`. That file holds Claude Code managed settings, the administrator policy for Claude Code, on Linux and in Windows Subsystem for Linux (WSL). It is separate from your Claude Desktop configuration. Check whether managed settings already exist on the host or distribution before you add anything, including files in a `managed-settings.d` folder in that directory. Add your key to existing settings; if there are none, create them and also set `parentSettingsBehavior` to `"merge"`.